Only one Sonnet from the 4.x generation is listed as able to run tool loops from its own code, and three from the 5 generation join it. The feature is programmatic tool calling in the Messages API. The older model is Claude Sonnet 4.6, and the newer ones are Claude Sonnet 5, Claude Sonnet 5.5, and Claude Sonnet 5.6. This set of four is the same on Claude Platform on AWS, Microsoft Foundry (hosted on Anthropic), Claude Models on Google Cloud (Anthropic managed), and the Claude API.